**A worked example for checking Claude coordinate rescaling**

*I wrote my own conversion from Claude's coordinates to the original scan. Got any known numbers I can test it against?*

Use an A4 page uploaded at 1075x1520 pixels to a standard-resolution-tier model (edge limit 1568, visual token limit 1568). Claude resizes it to 924x1307. Suppose Claude returns a table corner at (462, 653.5). Dividing by the resized dimensions gives relative coordinates of 0.5 on both axes, and multiplying by the original dimensions gives (537.5, 760.0). In Python:

```python
resized_w, resized_h = 924, 1307  # 1075x1520 on the standard tier
rel_x, rel_y = 462 / resized_w, 653.5 / resized_h
print((rel_x * 1075, rel_y * 1520))  # (537.5, 760.0)
```

A different result from your code means you should check the resized size it computes and the tier limits it uses.